**Renewed the `ant` sign-in, Ruby still gets 401**

*`ant models list` succeeds, so my login is clearly fine. Yet `Anthropic::Client.new` in Ruby keeps getting 401 from the Claude API. What's left to check?*

Check whether the two programs are looking in the same place. The `ant` command-line tool and the `anthropic` Ruby gem may be reading different configuration folders. In that case `ant` renews the sign-in in one folder while the gem goes on reading another, and the 401 continues.

The setting to inspect is the `XDG_CONFIG_HOME` environment variable:

```bash
echo $XDG_CONFIG_HOME
```

Look at it in the shell where you run `ant` and in the environment where your Ruby process starts, and work out whether both end up reading the same folder.